**Two settings behind data residency on Claude Platform**

Data residency on Claude Platform answers two separate questions: where does the model compute its reply, and where does data sit when it is stored? Each question has its own control, and the two controls are independent of each other.

The first control is the *inference geo*, the geography in which model inference runs. It works per request through the `inference_geo` parameter, and a workspace can also carry a default. Any Messages API call to `POST /v1/messages` can include the parameter, with one of two values:

| Value | Meaning |
| --- | --- |
| `"global"` | The default. Any available geography may serve the request, for optimal performance and availability. |
| `"us"` | Only US-based infrastructure runs the inference. |

Claude 4.6 and later models accept `inference_geo`. An earlier model answers a request that contains the parameter with a 400 error.

The second control is the *workspace geo*. It determines where data is stored at rest and where endpoint processing takes place, with image transcoding and code execution as examples of such processing. It belongs to the workspace as a whole and is configured in the Claude Console, so it is not something that an individual request selects.

Because the settings are independent, sending `inference_geo: "us"` decides the location of the model's inference for that call, while storage at rest and endpoint processing continue to follow the workspace geo.

Data residency is a stable feature. It is also eligible for zero data retention (ZDR), although restrictions apply to Covered Models.